A pharmacist reviewing charts needs a record of exactly what clinicians wrote, mistakes included. She told an extraction prompt to "extract only what the note says," but one output shows a corrected drug indication that the note never contained.

This is parametric-knowledge leakage, failure mode 4 in the catalog that ships with clinical-note-extract, a skill in the healthcare plugin of Anthropic's anthropics/healthcare repository. The term refers to the extracting model applying its own clinical knowledge despite that instruction. The catalog gives three forms: correcting a wrong drug indication, filling a normal range, and inferring a diagnosis from findings.

The skill's answer is Rule 3, "extract, don't know." The catalog traces the failure to a preference for a confident answer over an honest null, so `null` is the default and any positive value has to carry proof, such as a span quoted from the note.